**Briefing: Clarity Insights Skills - Automations.app**

Clarity Insights Skills - Automations.app is a plugin on the Claude marketplace at claude.com, where its listing carries an "Add to Claude" link. The plugin packages 17 Agent Skills, which the listing describes as advanced, and their subject is Microsoft Clarity (MSFT) insights.

The listing gives the scope of the 17 skills as these topics:

- behavioral metric contracts
- heatmap confidence
- click and scroll diagnosis
- conversion maps
- content and user intent
- performance and script errors
- funnel evidence
- cohort mix
- export limits
- consent-aware CRO (conversion rate optimization) decisions

Two of the skills show how different these topics can be. For content, `clarity-content-insight-depth` works from Clarity's aggregate Content Insights. It interprets article and content reading metrics, headline abandonment and browsing patterns, and its stated purpose is to improve educational or editorial pages.

For exports, `clarity-data-export-window-limit` has two jobs. It can review a result from the Microsoft Clarity Data Export API, where that result is authorized and sanitized, or it can plan an aggregate export contract that is secure and bounded. The constraints it diagnoses include UTC rolling windows, the three-dimension limit, quotas and the row cap.

One skill therefore concerns how readers behave on an article, while the other concerns the limits on data that comes out of Clarity through its export API. These descriptions are the listing's own claims about what the skills do.